Route setters at a climbing-gym chain ask an agent to regenerate wall layouts at odd hours, using scripts kept on the chain's server. The developer needs a Python process that is ready whenever a request arrives.

An always-on `EnvironmentWorker` for a self-hosted sandbox in Claude Managed Agents fits. The async client authenticates with the environment key, generated on the environment's Console page, and the worker receives the same key:

```python
import asyncio
import os
from anthropic import AsyncAnthropic
from anthropic.lib.environments import EnvironmentWorker


async def main() -> None:
    environment_key = os.environ["ANTHROPIC_ENVIRONMENT_KEY"]
    environment_id = os.environ["ANTHROPIC_ENVIRONMENT_ID"]
    async with AsyncAnthropic(auth_token=environment_key) as client:
        worker = EnvironmentWorker(
            client,
            environment_id=environment_id,
            environment_key=environment_key,
            workdir="/workspace",
        )
        task = asyncio.create_task(worker.run())
        await task


asyncio.run(main())
```

`worker.run()` loops until cancelled. Holding it as `task` provides the way to shut down: cancel the task on `signal.SIGINT` and `signal.SIGTERM` instead of killing the process, so the worker stops its in-flight work item and uploads changed memory files.